**Code review: error logging in a Python service that calls Claude**

The pull request wraps the service's own helper, `send_request()`, which calls the Claude API through the Anthropic Python SDK:

```python
try:
    send_request()
except APIStatusError as err:
    log.error("request failed: %s", str(err))
```

**Comment 1.** This flattens the failure into a single string. Version 2.5.0 (2026-11-04) added `error_code`, `details` and `api_message` on `APIStatusError`, so they can be logged as separate fields:

```python
try:
    send_request()
except APIStatusError as err:
    log.error(
        "request failed: code=%s message=%s details=%s",
        err.error_code, err.api_message, err.details,
    )
```

That release also added error classes for HTTP statuses and for API error codes, plus error details types and new error type values. Please confirm the project requires at least 2.5.0.

**Comment 2.** The ticket mentions trying `billing_policy`. Version 2.10.0 (2026-11-17) added that request parameter with beta support, so label it as beta in the config. The release also added billing errors worth distinguishing in logs: `contract_spend_limit_reached` on messages, `user_profile_billing_not_authorized`, and codes for linked billing refusals. Using the parameter raises the minimum version to 2.10.0.

**Comment 3.** The session monitor in the same PR keeps its own list of session error types. Version 2.4.0 (2026-11-02) added two that are missing from it: `tool_use_limit_reached_error` and `compaction_limit_reached_error`. Add both.

Requesting changes for comments 1 and 3.